**Upside, Base and Downside compared**

The 3-statement-model skill, from the model-builder plugin in Anthropic's anthropics/financial-services repository, has Claude switch a financial model among three cases using a dropdown toggle in the Assumptions tab and CHOOSE or INDEX/MATCH formulas. Each case has its own premise and an expected rank in the checks.

| | Upside | Base | Downside |
|---|---|---|---|
| Premise | Above-guidance growth, margin expansion | Management guidance or consensus estimates | Below-trend growth, margin compression |
| Net income, EBITDA, free cash flow (FCF), margins | Highest | Middle | Lowest |
| Coverage | Highest | Middle | Lowest |
| Liquidity | Highest | Middle | Lowest |
| Leverage | Lowest | Middle | Highest |

Leverage is the one row that reverses. Lower is better there, so the order is Upside < Base < Downside, while the other measures run Upside > Base > Downside. The last three rows make up the credit metric hierarchy check, which validates that Upside shows the strongest credit profile. They apply when credit analysis has been requested by the user or is explicitly required by the template; if debt covenants are also known, explicit checks compare actual metrics against the covenant thresholds.

The skill defines two liquidity ratios. The Current Ratio, Current Assets / Current Liabilities, measures short-term liquidity. The Quick Ratio, (Current Assets - Inventory) / Current Liabilities, measures immediate liquidity.

Beyond rank order, the scenario audit requires that the toggle switch all statements, that the balance sheet balance in all scenarios and that cash tie out.